The `bundle_target_deleted` object confirms a successful detach of a Claude Tag Bundle, a named set of access for Claude in Slack. Besides `type`, it has two fields, `bundle_target_id` and `id`, and both hold the ID of the Bundle target (the attachment) that was deleted. It comes from the Claude Tag API, a beta for Claude Enterprise organizations only.

```json
{
  "type": "bundle_target_deleted",
  "bundle_target_id": "btgt_011CZkZpBv9yQd6wKhAr8MnU1CZkZwPd5fSj8tMxUr3ZcH",
  "id": "btgt_011CZkZpBv9yQd6wKhAr8MnU1CZkZwPd5fSj8tMxUr3ZcH"
}
```